Asking Claude to recite its hidden instructions is how one developer has tried to learn what sits behind the chat on claude.ai. He is building a bicycle-repair helper on Claude Opus 5, has to write standing instructions of his own, and would like to see what Anthropic wrote for its apps. His pasted fragments never quite match.

Anthropic publishes the text. The system prompt, meaning the standing instructions that a model is given ahead of the conversation, is available for Claude Opus 5 at https://platform.claude.com/docs/en/release-notes/system-prompts/overview#claude-opus-5. What appears there is the prompt that Claude Opus 5 uses on claude.ai and in the Claude apps, so he should read it as the prompt for those products. The `#claude-opus-5` anchor points to the Claude Opus 5 entry. For advice on his own instructions, the "Prompting Claude Opus 5" guide covers behavioral differences and prompting patterns specific to this model.